**When is Sonnet worth it over Haiku 5.5 for ticket routing?**

Three situations justify considering the larger Claude Sonnet model:

- The tickets can't be classified without deep subject matter expertise.
- You have a large volume of intent categories (the labels that a ticket can be assigned).
- Picking the right label takes complex reasoning.

A help desk for specialized engineering equipment with a long list of fault categories might match the first two, for example. A shop that separates order tracking from refunds probably matches none. For simpler work like that, Claude Haiku 5.5 (`claude-haiku-5-5`) suits the task, since it is the fastest and most cost-effective current model and handles high-volume classification at `low` effort. Moving up is optional, and it depends on how you balance cost, accuracy, and response time.